The operations lead of a fully remote design studio is reviewing the tools her team uses to make and send client material, and a colleague in another time zone has suggested a plugin from the Claude marketplace called Docfarm. She asks what it is supposed to replace. Docfarm's listing names four products: it positions itself as an alternative to DocSend, Gamma, Lovable and v0. The listing also says it is built for "modern, remote, and distributed global workflows," which describes how her studio works. This comparison is Docfarm's own positioning. To judge it, she can hold her team's needs against what Docfarm says it does: hosting, sharing, tracking and collaborating on anything built with AI.